`requires anthropic-beta: compact-2026-09-04` is the wording in the 400 that the Claude API returns when an on-demand compaction request lacks its beta header. A later request that carries the signed summary block and omits the header fails differently: a 400 validation error says `compaction` is not one of the expected content block types, with no mention of the header. Send it on the compaction request and on every request carrying the block.

```python
response = client.beta.messages.create(
    model="claude-opus-5-6",
    max_tokens=8192,
    betas=["compact-2026-09-04"],
    messages=history,
)
```